**We switched a project tag key from free text to a fixed list. Can the Compliance API tell me which way the switch went?**

Yes. Query the activity feed with `GET /v1/compliance/activities` and look for `claude_project_tag_key_updated` activities. A tag key is a label for Claude projects, such as a cost code. When `action` is `"allowed_values_changed"`, the activity includes `allowed_values_type`, which describes what the key accepts after the change:

- `"list"`: only values from the key's list are accepted.
- `"any"`: a value need not be on the key's list.
- `"unspecified"`: the third possible value of the field.

Your switch to a fixed list would show `"list"`. The field is present only for that action, so don't expect it on other updates to the key, such as `"archived"`.